Enterprise customers of an MCP server sometimes need broader permissions than other users, and multi-tenant servers give each customer a different address. Neither situation forces a developer to create several listings for Claude. Elevated permissions or tenant-specific configuration can go on a separate URL that customers add by hand as a custom connector. Per-tenant addresses fit a URL pattern, which requires the **Verified** label, limits authentication options and rules out file transfers. Either way, a single listing in the Anthropic Directory covers these customers.